Keeping an organization's hooks, prompt content, settings and tool policy away from personally installed Claude Code plugins takes a hook on many engine events. One built-in mod covers files (`fs.write`, `fs.stat`, `fs.list`), processes (`process.run`, `process.spawn`), the environment (`env.get`, `env.set`) and version control (`vcs.detect`, `vcs.diff`, `vcs.isolate`, `vcs.list`, `vcs.status`, `vcs.release`). Its list extends to `wasm.compile`, `telemetry.log`, `plugin.register`, `classic.*`, `settings.*`, agent events, prompt events such as `prompt.compose` and `prompt.submit`, and tool events such as `tool.call`, `tool.check` and `tool.judge`. That mod is `sec-default`.